Checking a prompt's size before sending it to Claude costs nothing, though the number of checks per minute is capped. The Start usage tier allows 5,000 requests each minute, Build allows 10,000, and Scale allows 20,000. A developer who needs more than the tier provides can ask for higher limits. These figures belong to the token counting endpoint, which the Python SDK exposes as `client.messages.count_tokens`.